# Pairing session: three failures while scripting a Claude Tag Bundle and channel

Two engineers at a Claude Enterprise organization were automating Claude Tag with its beta API, which only such organizations can use. The script filled a Bundle (repositories, plugins, credentials and domain entries) and then set up a Slack channel.

**Priya:** Reading the Bundle's plugins gives me `403`. There's no `error.details.error_code` in the body.

**Tomás:** A code would have meant the kind of key, its scopes, or a change we can't make. Without one there are two suspects. Where is the script running?

**Priya:** In a Claude sandbox with restricted network access.

**Tomás:** Send it from outside the sandbox. The other suspect is a customer-managed encryption key. With CMEK, any request for a Bundle's repositories, plugins, credentials or domain entries can return `403`, reads included, and the Anthropic account team says which restrictions apply.

**Priya:** From my laptop the read works. Adding a plugin returns `400`, again with no code.

**Tomás:** Then the input is invalid, or the operation doesn't apply to this channel, workspace, Bundle or organization. What does the message name?

**Priya:** The entry I added. I passed a display name.

**Tomás:** An added entry has to be a plugin ID. An unknown field in a plugins request fails the same way, and so does a repository entry that matches none of the accepted forms.

**Priya:** Fixed. Now Set Up Slack Channel returns `404`.

**Tomás:** It confirms four things first: the channel is in the workspace, it isn't archived, Claude's Slack app can see it, and the workspace has the app installed. If we owned the workspace through an Enterprise Grid, the app would have to be on the Grid.

**Priya:** The channel was archived last month.